**`human_review_on_with_external_storage` and `approval_required`**

`human_review_on_with_external_storage` is an error code that the Claude Admin API can return in `error.details.error_code` when you attach a Google Cloud Storage bucket for Enterprise Frontier Safeguards (EFS, beta). An attach alone leaves Anthropic Human Review as it was, so the fix is to set `inference_data_privacy.human_review` to type `disabled` in the same request. This is the argument in the Python SDK's `client.beta.organization.workspaces.update` call:

```python
inference_data_privacy={
    "safeguards_storage": {
        "type": "external",
        "external_storage_id": "estrg_01SDCCSbTxrXDpWc1phhtcfK",
    },
    "human_review": {"type": "disabled"},
},
```

The related code `approval_required` means that Anthropic must approve turning Human Review off.